Priya runs IT for a mid-sized architecture firm whose staff use claude.ai. Her director wants an inventory of the conversations started last quarter, and so far she has been asking team leads to paste chat titles into a shared spreadsheet. The result is patchy and always late.

The Claude API's compliance endpoints include List chats, which covers this need. It lists chat metadata, meaning details about each chat such as its ID, name, creation time, project and model, with filtering options built for targeted compliance review.

```http
GET /v1/compliance/apps/chats
```

Priya can narrow the listing by user, organization, project or time window through query parameters. A project filter works only together with `user_ids[]`. If she leaves out `user_ids[]`, the query is org-wide.